**Q: Quick check before I add IP Author to Claude: I believe it has tools for uploading a document and for downloading in bulk. True? What are they called?**

True. The tool list for IP Author, a patent search and analysis plugin in the Claude marketplace, includes `document_upload`, `document_status` and `bulk_download`. The two tools you have in mind are `document_upload` and `bulk_download`, and `document_status` shares the `document_` prefix with the first. These three are listed alongside search and analysis tools such as `prior_art_search` and `landscape`. IP Author's listing also names preparing downloadable research artifacts as one of the plugin's capabilities.